Who can help when an organization doesn't have customer-managed encryption keys (CMEK) turned on? The sign in the Claude Console is a Data retention page with no **Encryption keys** section after **Organization** is selected in the dropdown menu at the top. If the user's role does include that section, the remaining cause is that CMEK is off for the organization. The people who turn it on are the organization's Anthropic account team.